# Adoption checklist: where Claude Fable 5.1 runs and what comes with it

Work through these checks before deploying Claude Fable 5.1 (`claude-fable-5-1`).

**Confirm the platform.** The model can be called through the Claude API, Claude in Microsoft Foundry, Claude Models on Google Cloud (Google managed), Claude in Amazon Bedrock, and Claude Platform on AWS.

**Confirm beta features separately.** A feature's platform list can be narrower than the model's. Per-message effort, which changes effort for later turns while preserving the prompt cache, launched in beta on the Claude API on September 1, 2026, and reached Google Cloud on September 3 with the same `mid-conversation-output-config-2026-07-01` header.

**Confirm the retention arrangement.** Claude Fable 5.1 requires 30-day data retention, as do Claude Mythos 5.1 and Claude Fable 5. Zero data retention is not available for these models unless Anthropic has expressly authorized it.

**Know how output is marked.** Two mechanisms apply. Anthropic's text watermark is carried by text that Claude Fable 5.1 and Claude Mythos 5.1 generate. C2PA Content Credentials are carried by supported image, video, and audio files under specific conditions: Claude produced the file through the code execution tool, and you retrieve it through the Files API on the Claude API.

**Plan no engineering work for marking.** Requests stay as they are, and so does the code that handles responses. An application that downloads a supported image made with the code execution tool through the Files API on the Claude API receives the credentials with the file.